**Porting a long-running agent from Managed Agents over to raw Messages API calls. Will history still be compacted the way it was?**

Only if you turn it on. The two Claude Platform products handle this differently. In Managed Agents, compaction is always on, and it compacts the session's conversation history so that it fits the context window. The Messages API makes you opt in to threshold compaction, the automatic summarizing of older context at a token threshold.

After the port, add a `compact_20260112` edit to `context_management.edits` and send the beta header `compact-2026-01-12`, since the feature is in beta. By default it starts at 150,000 input tokens. Your client also has to append each response, including any `compaction` block, to its messages.